Which MCP (Model Context Protocol) servers a Claude Code cloud session uses depends on whether it's a thread in a project. Cloud threads in a project rely on your claude.ai connectors. Outside a project's threads, the servers come from your repository: a session that has one repository loads the server definitions you committed there in `.mcp.json`.